Failing pipelines and stale feature flags at Carvana are caught by checks that run once an hour, and the fixes get started as part of the same work. This scheduled approach helps engineers stay focused on higher-priority tasks, according to Alex Devkar, the online car retailer's SVP of Engineering and Analytics. Anthropic's case study of Carvana lists these hourly checks among the jobs the company's teams give to Claude Tag.